# Worked Example: An Eviction Matter in Claude for Law School Clinics

Law school clinics give free legal services to people who can't afford representation, with law students working under clinical professors. Housing is one of their areas, along with immigration, family law, consumer protection, criminal defense and civil rights. This hypothetical follows a student in a housing clinic using Claude for Law School Clinics, a plugin in Anthropic's anthropics/claude-for-legal repository.

**Intake.** A tenant facing eviction arrives, and the student runs `/client-intake`. The structured intake uses a practice-area template, spots issues that cross into other areas, raises conflict flags and triages. Whether to take the case is a decision the command does not make.

**Analysis.** Once the clinic accepts the matter, `/memo` supplies a scaffold in IRAC form (issue, rule, application, conclusion) with research gaps flagged. The student writes the analysis.

**Drafting.** The `/draft` command produces a jurisdiction-aware first draft of the eviction answer. It is not final work product.

**Communication.** To confirm an appointment or request documents, the student uses `/client-letter`. Substantive advice is outside that command and goes through `/status client` or a conversation. Each call, email, letter or in-person contact is added to the append-only `/client-comms-log` for the case, which holds no substantive legal analysis. A court-ready summary can come from `/status`, which files nothing.

**Review.** Every output here is a draft for student analysis and attorney review that is marked, gated and logged. The plugin scaffolds, the student reasons, and a supervising attorney reviews. According to the plugin's README, nothing leaves the clinic without passing through the supervision model the professor set at setup.